`blocked_domains` and `allowed_domains` are the two domain filter parameters accepted by Claude API server tools that access the web, such as web search. Each one is a field on the tool object and governs which domains Claude can reach. A request uses one of the two and never both.

```json
{
  "type": "web_search_20250305",
  "name": "web_search",
  "allowed_domains": ["example.com", "docs.python.org"]
}
```

This definition gives web search an allowed list of `example.com` and `docs.python.org`.